Before writing any loader code, a data engineer at a grocery delivery company wants to design the warehouse table for employees' cloud conversations with Claude. She needs to know which columns to create.

For Claude Enterprise organizations, the Compliance API's remote session list (`GET /v1/compliance/apps/sessions/remote`, called with a Compliance Access Key scoped `read:compliance_user_data`) returns a `data` array and a `next_page` token. One entry of `data` looks like this:

```json
{
  "id": "cse_01WpQrStUvXyZaBcDeFgHjK6",
  "organization_uuid": "91012d09-e48b-438e-a489-1bebfd8fa6f9",
  "user": {
    "id": "user_01WxYzAbCdEfGhJkMnPqRsTu",
    "email_address": "user@example.com"
  },
  "agent_id": null,
  "started_by_user": null,
  "status": "active",
  "created_at": "2026-07-01T17:04:05Z",
  "updated_at": "2026-07-01T18:00:41Z",
  "product_surface": "cowork_remote",
  "claude_project_id": "claude_proj_01KGp4eZNug9ri4kE35RSppq",
  "scheduled_task_id": null,
  "tags": {}
}
```

The columns for `user`, `agent_id`, `started_by_user`, `product_surface`, `claude_project_id` and `scheduled_task_id` must accept `null`. The list holds metadata only; transcripts come from `GET /v1/compliance/apps/sessions/remote/{session_id}/messages`.